Before merging a rewrite of his payment retry logic, Sanjay wanted more than a quick skim. His teammates were out, and his habit of asking Claude in the terminal to "look this over" several times with different wording seemed like a clumsy way to get thoroughness.

Ultrareview in Claude Code is built for this need. It runs a deep code review using multiple agents, and it does so in a cloud sandbox rather than on Sanjay's laptop. Two properties make it fit: the review is deep rather than a single pass, and it is multi-agent, so he doesn't need to simulate several reviewers by repeating his request.

Ultrareview is distinct from a general cloud session, in which Claude works on a task such as writing a fix. When the goal is a rigorous examination of code, Sanjay chooses Ultrareview.